**`web_search` and `web_fetch` execute outside the sandbox**

`web_search` and `web_fetch` are Claude Managed Agents tools (beta header `managed-agents-2026-04-01`) that execute on Anthropic's servers. Because the sandbox does not run them, the environment type decides whether the environment constrains them at all:

- Cloud environment with `limited` networking: its `allowed_hosts` list applies to both tools.
- Cloud environment with `unrestricted` networking: no limit from the environment.
- Self-hosted environment: no limit from the environment.

An `allowed_domains` or `blocked_domains` list on a tool's entry narrows that tool further.